**High stakes, many rules, or changes that destroy data**

Work that is high-stakes, destructive, done in batches or governed by complex validation rules benefits from finding errors early. Since complex, open-ended tasks are where Claude may slip, an Agent Skill (a package of instructions and scripts for Claude) can hold execution back until a script has examined a structured plan written by Claude. Skill authors call this arrangement plan-validate-execute, after its three stages.